The `contains` eval is one of the Promptfoo checks in the Claude Cookbook guide "Summarization with Claude" (August 7, 2024), and it failed often in the recorded results. The probable cause was that some documents did not hold the information required in the XML tags. The guide offers this as an example of analyzing Promptfoo results for strengths and weaknesses, and it recommends refining such an eval so that summarization performance is assessed accurately.